**Can a row have a tag value but no project?**

*I'm writing validation for a Usage and Cost Analytics API report grouped by project and by project tag. Which blank combinations should I allow?*

Allow two kinds of blank rows, since both are expected. In a report grouped by both dimensions, a row without a project ID has no tag value either, so the combination in your title doesn't occur.

The second kind has a project ID and no tag value. It holds usage in a project that had no value for that tag at the time of the usage. An upgraded project whose tags weren't copied is one example.

Reports that include chat and session tags are a separate case. This reporting is in beta, under the header `analytics-usage-cost-2026-08-24`.